Preparing for an interview at a legal technology company, a software developer wonders whether AI there lives only in the product that lawyers see or also in how the product gets built. At Legora it is both. Anthropic's customer story says that Legora uses Claude throughout its legal platform and that, beyond the platform, it now uses Claude Code to accelerate development. The story lists faster development speed with Claude Code among the main things Legora does with Claude, and presents it as part of an expanding collaboration with Anthropic. CEO Max Junestrand explained the outlook behind it: "Technology doesn't stand still—you have to stay at the forefront of innovation to deliver the best services to clients."